**Q: Am I right that the Clinical Trial Forecast skill has Claude drop a fact entirely when it can't cite anything for it?**

Yes. The skill's sources reference, clinical-trial-forecast/reference/sources.md in Anthropic's anthropics/life-sciences repository, puts it in one sentence: "A fact with no source you can cite does not go in." A citation means an inline bracketed NCT id, PMID, DOI or URL, or the path of an attached document that has no identifier of its own. The same file tells Claude never to fill a gap from memory as if it were sourced. Claude says what is missing in the gaps field and, when a specific paper would settle it, in paper_requests.